Email addresses can change, so they make an unreliable way to match a request to a user's settings. When the Claude for Office add-in calls an admin's bootstrap endpoint with an Entra token (which happens if the manifest sets `entra_sso=1`), the `upn` and `preferred_username` claims carry this risk. The claude-for-msft-365-install plugin's bootstrap command names a different lookup key, one that stays fixed: the user's object ID, found in the `oid` claim.